A chess-coaching app's proxy forwards requests to the Claude API and passes along only the beta headers on its allowlist. The list is empty, since the app's web search never needed one. A teammate is adding another Anthropic-run tool and asks whether the list must change.

For the advisor tool, it must. The advisor tool is a server tool, so it runs on Anthropic's infrastructure and the app writes no execution code for it. Its `type` in the `tools` array is `advisor_20260301`, and it requires this beta header:

```
anthropic-beta: advisor-tool-2026-03-01
```

The proxy's allowlist needs `advisor-tool-2026-03-01`, and the request needs both pieces, the type and the header. This sets the advisor tool apart from web search, web fetch, code execution and tool search, which are server tools with no beta header. Supported models vary by tool.